Pinning a session doesn't protect it from automatic deletion in Claude Desktop on third-party (3P). What matters is the later of two moments: the last activity, for example a message, and the app's import of the session. Opening a chat or a task qualifies as activity from Claude Desktop 20.10192.0 on, while in older versions it qualifies only until the app quits. The time elapsed since that later moment is the session's idle time, which retention keys such as `chatSessionRetentionDays` limit.